**Q: If my Go service gets tracing spans from the Claude SDK, does that mean I'm also seeing spans from Anthropic's API?**

No, the two are separate. OpenTelemetry export launched in beta on October 14, 2026, so that you can trace Messages API requests and Claude Managed Agents sessions in your observability platform. Spans, the records that make up a trace, can come from two places:

- **The Claude SDK** emits spans in Python, TypeScript, C#, Go, Java, PHP, and Ruby, so your Go service is covered.
- **The API** supplies spans once you add an OpenTelemetry destination in the Claude Console.

To see spans from the API as well as from the Go SDK, add that destination in the Console.